The "format" prompt in the Claude Academy course's example Model Context Protocol (MCP) server has to know which document to work on. Its code in `mcp_server.py` places a document identifier between `document_id` tags in the prompt text. The Python MCP client sends that identifier when calling `get_prompt`, as an entry in the arguments dictionary under the parameter name `doc_id`.

```python
args = {"doc_id": doc_id}
result = await self.session().get_prompt("format", args)
```